# User profiles in the Anthropic Python SDK

The Anthropic Python SDK groups its user profile methods under `client.user_profiles`, where `client` is the SDK's client object. In the signatures below, `**params` stands for keyword arguments passed to the call, and `user_profile_id` identifies one profile.

Three methods return a single `UserProfile`. A new profile comes from `create(**params)`, which sends POST /v1/user_profiles. An existing one is read with `retrieve(user_profile_id)`, a GET to /v1/user_profiles/{user_profile_id}. Changes go through `update(user_profile_id, **params)`, which uses POST on that same ID path.

The other two methods return different types. Calling `list(**params)` sends GET /v1/user_profiles and gives back `SyncPageCursor[UserProfile]`. Calling `delete(user_profile_id)` sends DELETE /v1/user_profiles/{user_profile_id}, and its result is a `DeletedUserProfile`, not a `UserProfile`.

Action URLs are a nested resource that belongs to a profile. The call `client.user_profiles.action_urls.create(user_profile_id, **params)` posts to /v1/user_profiles/{user_profile_id}/action_urls and returns a `UserProfileActionURL`. Unlike the profile's own `create`, it takes a profile ID as its first argument.

```python
def profile_calls(client, user_profile_id, new_params, changes, url_params):
    created = client.user_profiles.create(**new_params)                 # UserProfile
    fetched = client.user_profiles.retrieve(user_profile_id)            # UserProfile
    updated = client.user_profiles.update(user_profile_id, **changes)   # UserProfile
    action = client.user_profiles.action_urls.create(
        user_profile_id, **url_params
    )                                                                   # UserProfileActionURL
    deleted = client.user_profiles.delete(user_profile_id)              # DeletedUserProfile
    return created, fetched, updated, action, deleted
```